Keeping track by hand of which cached segments to reuse stopped being necessary for Claude 3.7 Sonnet developers on March 13, 2025. Once a cache breakpoint is set, the longest prefix that was cached earlier is found and read automatically, which Anthropic said reduces the developer's workload and frees up more tokens. The Anthropic API and Google Cloud's Vertex AI were the platforms listed at launch. Anthropic presented this update to prompt caching, its feature for reusing stored context across API calls, under the heading simpler cache management.